Procedure, Medication, Imaging, Device, Therapy and Facility are the six service types a prior authorization request can carry in Anthropic's prior-auth skill (GitHub repository anthropics/healthcare). Alongside the type, Claude asks for a service description, CPT/HCPCS codes and ICD-10 diagnosis codes; the member's name, ID, date of birth and state; the 10-digit NPI identifying the ordering provider; and clinical documentation, which the user can paste, upload or summarize. Collecting all of this is Step 1 of the skill's Intake & Assessment subskill.